The verifier patterns file of the math-olympiad skill (`verifier_patterns.md`, in Anthropic's claude-plugins-official repository) contains 13 patterns for checking candidate proofs. By the file's own account, they were taken from a larger set of 59 patterns that came out of real research sessions. What these 13 share is that none of them needs grep, fetch or compute, which suits a verifier limited to reasoning.